Ordering more pieces does not raise every cost in the same proportion. The setup bill stays fixed and is shared among a larger number of units. Material rises in a roughly straight line with quantity, while labor also rises but frequently gets better through a learning curve. This account of how costs move across quantity breaks is given in `cost-buildup.md`, a reference file of the quote-build skill in the Claude for Manufacturing plugin.